**Cross-session messaging in Claude Code**

Cross-session messaging is a Claude Code feature that lets Claude list your other Claude Code sessions and deliver messages to them. The other session can run on the same machine, on another machine or in the cloud. If a change in one session breaks what another is building on, Claude can warn that session before you notice. If one session settles a question another is blocked on, Claude can send the answer across. The feature needs Claude Code v2.1.224 or later on macOS and Linux, or v2.1.234 or later on native Windows.